A developer adding an assistant to a home-brewing recipe app knows what she wants: if Claude Fable 5.2 declines a question, Claude Opus 4.8 should answer instead. Her Go code currently calls `client.Messages.New`, and she needs to know what to change.

The feature is the server-side refusal fallback (beta). In the Claude Go SDK it takes three things: the `client.Beta.Messages.New` method, the beta constant and the `Fallbacks` parameter.

```go
resp, err := client.Beta.Messages.New(ctx, anthropic.BetaMessageNewParams{
    Model:     "claude-fable-5-2",
    MaxTokens: 16000,
    Betas:     []anthropic.AnthropicBeta{anthropic.AnthropicBetaServerSideFallback2026_07_01},
    Fallbacks: anthropic.BetaFallbacksParamUnion{
        OfBetaFallbackArray: []anthropic.BetaFallbackParam{{Model: anthropic.ModelClaudeOpus4_8}},
    },
    Messages: []anthropic.BetaMessageParam{ /* ... */ },
})
```

A policy decline is then re-served by the fallback model within that call. This shape is documented only for the Claude API and Claude Models on Google Cloud (Anthropic managed); on other platforms, register the client-side middleware from `lib/betafallback` instead.